A plan that refuses to continue because the credentials belong to a different Anthropic organization is doing what the configuration asked for. The beta Anthropic Terraform provider runs this check on each plan when the configuration is pinned to one organization. To set up the pin, copy your ID from the output of `ant auth status` or from the Claude Console's Organization settings page, then supply it to the provider's `organization_id` argument:

```hcl
variable "organization_id" {
  type = string
}

provider "anthropic" {
  organization_id = var.organization_id
}
```